Procurement, supply chain, and category management at multi-billion-euro retailers and CPG (consumer packaged goods) companies are spread over many systems. A single process can touch an ERP (enterprise resource planning system), a supplier portal, a spreadsheet, email, and a phone call. Building AI agents that run these processes across all of those channels is the business of Duvo, an EMEA software startup profiled in an Anthropic customer case study.